Connectors on Claude Team and Enterprise plans are set up in two stages. A connector is a link between Claude and an outside app or service, such as an issue tracker. An Owner of the organization first adds the connector for the organization. After that, each member connects to it using their own account. The Owner's step makes the connector available, and the member's step establishes that person's connection.